`clear_at` set to `"next_user_message"` creates a turn-scoped system message in the Claude Messages API: one-turn guidance that clears once a later user message arrives. It is text-only and takes no `tool_addition`, `tool_removal`, `output_config` or `cache_control`. After clearing, it must stay in `messages` byte-for-byte on later requests. The field works on select models and needs the beta header `mid-conversation-system-clear-at-2026-08-21` in `anthropic-beta`.

```json
{
  "role": "system",
  "content": "Answer this one in a single paragraph.",
  "clear_at": "next_user_message"
}
```